A chemistry homework helper sends students' problems to Claude Opus 4.8 through the Claude API. Its developer assumed that the model would deliberate on its own before tackling a hard stoichiometry question, and left the request with no setting for that.

On Claude Opus 4.8, thinking is off unless the request turns it on explicitly. The feature to enable is adaptive thinking, and the request needs this setting:

```text
thinking: {type: "adaptive"}
```

A request to Claude Opus 4.8 that omits the setting runs with thinking off, however hard the chemistry problem is. Once adaptive thinking is enabled, its triggering behavior is steerable through the prompt, so the developer can add guidance if the model thinks more often than the homework helper needs.